The founder of a small software company has a sales team with no programmers on it, and he doubts that such people could ever build their own internal tools. He wants one example where it happened. Anthropic's case study of OpusClip, an AI video clipping platform, offers one. It reports that six months before it was written, no one on OpusClip's B2B (business-to-business) revenue team had written production code. By the time of the case study, that ten-person team was using Claude Code to build and maintain three kinds of systems itself: call intelligence, meaning analysis of sales calls; renewal automation; and customer dashboards. The founder can note that the claim covers maintenance as well as the initial build.